Users of a travel-booking site say that the itinerary assistant started answering differently sometime last month. The developer has been tracking prompt edits in a spreadsheet, and the spreadsheet has gaps. She wants to know which revisions exist and when each was made.

Claude Managed Agents (beta) creates a new version whenever an update changes an agent, and those versions can be listed. In the PHP SDK (1.0.0 or later), call `versions->list()` with the agent ID and iterate with `pagingEachItem()`:

```php
foreach ($client->beta->agents->versions->list($agent->id)->pagingEachItem() as $version) {
    echo "Version {$version->version}: {$version->updatedAt->format(DateTimeInterface::ATOM)}\n";
}
```

The loop covers all versions of the agent. Each item carries a `version` and an `updatedAt` date, which accepts `->format(DateTimeInterface::ATOM)` for printing. She compares those timestamps with the dates of the user reports to see which version appeared in that period.